**Where does `scope_id` go? I'm on `client.files` in TypeScript**

*A colleague said it narrows a file list to one agent run, and I assumed the stable client was the place for it.*

Your colleague has the purpose right, but the stable client is the wrong place. On the Claude Files API, `scope_id` limits a file list to the files of one Managed Agents session. It works under a Managed Agents beta header, which makes it a beta Files feature.

Beta Files features go through the SDK's beta namespace with the feature's beta passed in. In TypeScript, that means calling `client.beta.files` and putting the Managed Agents beta in `betas`. Python and Ruby use those same names, while Go and C# use `client.Beta.Files` with `Betas`.